**Decision guide: which Plugin field answers which rollout question**

An administrator reviewing how a Plugin is distributed in claude.ai can answer most questions from the Plugin object of the Plugins API. That API is for Claude Enterprise organizations; Claude Platform (Claude Console) organizations and those with HIPAA readiness enabled do not have it.

**To learn what members get by default,** read `organization_installation_preference`. On an organization-owned Plugin it holds the organization-wide installation setting, which applies to each member unless one of that member's RBAC Groups has its own. Expect `required`, `auto_install`, `available` or `not_available`, and accept other strings, since a stored value that the API does not yet name is passed through unchanged.

**To learn where that setting came from,** read `organization_installation_preference_inherited`. True means the Plugin has no organization-wide setting of its own and is showing the default of its plugin marketplace.

**If both fields are null,** that is what a member-owned Plugin reports. Such a Plugin has shares in place of an installation setting.

**To learn whether the Plugin brings an MCP server or a CLI,** read `reach`, which classifies the version served to members. Declaring either one, or something that counts as one, yields `remote`.

**To learn whether it declares hooks or similar components,** look for `privileged`. Among versions that are not `remote`, that value covers any that declare a hook, a monitor, a language server, settings or a Claude Code workflow. A hook that posts to a URL still leads to `privileged`, not `remote`, and a single file in a root-level `workflows/` folder counts as a workflow. Pre-approved tools and `!` shell commands in Markdown also lead to `privileged`.

**When the version is neither `remote` nor `privileged`,** `reach` is `contained`. A `null` means the version is not classified.